**Is the agent's turn finished? A test for Rust clients of Managed Agents**

A build script that hands work to a Claude Managed Agents (beta) session needs a rule for when to stop listening. Two situations count as finished. In the first, the session was terminated, which the Rust SDK reports as `SessionStatusTerminated(_)`. In the second, the session went idle for any reason except `"requires_action"`, which appears as `SessionStatusIdle(idle)` and is tested with `idle.stop_reason.kind() != "requires_action"`. If the stop reason equals `"requires_action"`, the turn is not over and breaking out of the loop would be wrong.